**Who should do the signup for a brand-new Claude Console organization, and what does it involve?**

The intended owner should do it, because whoever signs up becomes the organization's Primary Owner. That person needs a work email address not already registered with Anthropic.

1. Sign up with "Continue with Google" or "Continue with email". Domains that use single sign-on also see "Continue with SSO".
2. Verify the address through the link sent to that inbox.
3. Fill in the organization details form, including organization name, entity type, country and intended use, and choose "Complete setup".

The organization is created automatically with a default Workspace, and the person lands in its Console.